**Q: Debugging Claude prompt caching on Amazon Bedrock. Whose docs do I trust for the usage field names and what happens when caching fails?**

Go to AWS's prompt caching documentation. Anthropic's docs send Amazon Bedrock users there for three things: the per-model minimums, the failure behavior, and the names of the usage fields.

Anthropic also states that the minimum cacheable prefix, the shortest prefix a model will cache, applies on every platform where that model is available. Examples are 512 tokens for Claude Opus 5, 1024 for Opus 4.8, and 4096 for Haiku 4.5. Treat those numbers as the general rule, and confirm the Bedrock specifics with AWS before writing monitoring code around a field such as `cache_creation_input_tokens`.